**Live artifacts**

Live artifacts are interactive pages that Claude saves on people's computers. Since the week of December 7–11, 2026, admins can turn them off, which stops Claude from making them. Anthropic offers this control to organizations that use Claude Desktop on third-party (3P), the setup in which Claude runs through a provider the organization chooses, such as Amazon Bedrock.